The Compliance API includes Claude for Outlook sessions for Enterprise organizations that have the Compliance API enabled. No additional setup is required, and the same Compliance Access Keys apply. Enterprise audit logs are a separate feature from the Compliance API, and their coverage differs: Claude for Outlook is not included in Enterprise audit logs.